**I hop between about six repos, and in every single one I end up telling Claude Code that I use pnpm. Is there somewhere I can say this once and be done with it?**

Put it in `~/.claude/CLAUDE.md`. Claude Code automatically reads markdown instruction files named `CLAUDE.md`, and the one at that path applies to every project on your machine, which makes it the right home for personal preferences:

```markdown
I use pnpm, not npm.
Always suggest tests.
```

Claude merges this file with each project's own `CLAUDE.md`. Details that belong to a single project, such as its architecture and commands, go in that repository's root file instead.